**Case analysis: matching N26's manual tasks to its Claude deployments**

This exercise takes the difficulties that the digital bank N26 faced and sets them beside what it later did with the AI assistant Claude, as told in Anthropic's customer story. The story does not state which Claude model version N26 used.

**Step 1: state the difficulty.** N26 was rapidly scaling its customer base across European markets while many essential processes stayed manual, document-heavy and time-consuming. Teams gave increasing time to document classification, information extraction, translation, and the drafting of materials from complex multilingual sources.

**Step 2: note the size of the response.** Work with Claude began in 2024. Inside the first year, N26 had integrated it into more than 15 internal applications and had grown its AI initiatives fivefold.

**Step 3: look at customer volume and language.** The bank's customer-facing virtual assistant operates around the clock and provides instant support in five languages. Out of customers' sight, Claude analyzes thousands of conversations each day. It summarizes the interactions and identifies trends, with the purpose of helping to improve service quality.

**Step 4: look at drafting.** Drafting was on the list of time-consuming tasks, and it appears again in financial crime analysis. There Claude auto-drafts investigation reports, synthesizes customer data and recommends actions. Its part is to assist the analysts.

**Step 5: keep the scope in view.** The assistant, the conversation analysis and the financial crime support are only a few of the deployments. The story describes several in detail and says that together they span the full customer service lifecycle.